**Q: Round four of tuning my Claude app shows a modest gain. It looks plausible, but what evidence should back it before I believe it?**

A behavior you can point to. Two examples of such evidence: a shift in how often the mechanism you changed actually engaged, or specific cases that flipped in the traces. Say the round edited when a tool gets called; you'd expect traces showing that tool called at a different rate. If the score moved and you can't identify what moved it, the "win" is as likely to be noise or a measurement artifact as a real improvement. In eval hill-climbing, tie each delta to a mechanism and distrust the deltas you can't explain.